**Q: I've been building agents for a while, and the ones that run for a long time keep piling up context. Has Anthropic presented anything on stopping that bloat?**

The Code with Claude session "Getting more out of the Claude Platform" addresses this problem. It presents three Claude Platform capabilities as ways to keep context lean for long-running agents: tool search, programmatic tool calling and compaction. In the words of its description, viewers "learn to keep context lean for long-running agents with tool search, programmatic tool calling, and compaction." Managing context is one of the session's three stated aims, together with cutting cost and boosting intelligence. The session is listed on claude.com with a recording.